**We're moving from Claude Platform to Claude Models on Google Cloud (Anthropic managed). Today only Sealed Safety Data goes to our bucket. That carries over unchanged, right?**

No, the Google Cloud offering asks for more. Under Enterprise Frontier Safeguards (EFS, in beta), Claude Platform treats customer-owned storage, meaning a bucket in your own cloud account, as optional for Transcripts and Safety Cases. That is why your current arrangement works. Claude Models on Google Cloud (Anthropic managed) makes the bucket mandatory for both, so Transcripts (readable copies of a prompt and response) and Safety Cases (which your team reviews) must go there after the move.

Sealed Safety Data, which holds prompts, responses, and model reasoning encrypted in Anthropic's format, needs customer-owned storage on both platforms, so that part stays the same.